**Q: I tried adding our connector on my phone, and a colleague tried through a plugin. Neither of us got the Continue with Claude prompt. Is our setup broken?**

Both results can be expected behavior, because the place where someone connects matters. The **Continue with Claude** dialog box, which offers sign-up from your connector in the Sign in with Claude beta, doesn't appear in Claude for iOS or Claude for Android.

It also doesn't appear when a person adds a plugin, meaning a bundle of connectors and tools, that includes your connector along with others. In the plugin case, the dialog box can still show up later, during the plugin's setup.